A film post-production studio is sketching a table to track Anthropic's signed record of access events. The engineer needs a stable identifier for the record and a rule for what should show up in it.

On Claude Platform that record is the transparency log, in beta as part of Access Transparency for eligible customers. Each organization has its own append-only, cryptographically signed log, structured as a Merkle tree. Its identifier is the origin string, which never changes for the life of the organization:

```text
axt.anthropic.com/<your organization UUID>
```

The engineer takes the UUID from the Organization page in the Claude Console and builds the string locally, without reading it from an API response.

The rule for contents is narrow. The log receives each `anthropic_access` and `cmek_preserve` event recorded for the organization after the log was created.